A printed line such as the one below is a Pydantic model, not a JSON string.

```text
name='John Smith' email='john@example.com' plan_interest='Enterprise' demo_requested=True
```

It appears because the Anthropic Python SDK handled the conversion in both directions. On the way out, it transformed the model's schema and sent it as `output_config.format`, the Claude API field for JSON outputs. On the way back, it validated the reply from `claude-opus-5-6` and placed the parsed model in `parsed_output`. A developer gets all four steps by passing the Pydantic class as `output_format` to `client.messages.parse()`.